An inventory service written in Python has a schema file full of limits such as `minimum`. The developer has been deleting these by hand and retyping them as notes on each field, and he wants to review the final version before anything is sent.

Structured outputs on Claude Platform make Claude's response follow a JSON schema, but the API doesn't support every constraint. The Python SDK's `transform_schema()`, from the `anthropic` package, automates his workaround by moving unsupported constraints into field descriptions. It takes either a raw schema or a Pydantic model.

The function differs from `client.messages.parse()` in that it hands back the transformed schema and sends nothing. He can inspect and edit the result, then put it under `schema` in `output_config={"format": {"type": "json_schema", "schema": ...}}` when he calls `client.messages.create()`.